**Forum answer: "I begged Claude for valid JSON and my parser still crashes"**

> My Python script turns meeting notes into a small status report. The prompt spells out the JSON format in detail, yet I sometimes get a missing key or a string where I wanted a boolean. What else can I put in the prompt?

Stop editing the prompt and use structured outputs on the Claude API. Invalid JSON, missing fields, inconsistent types and other schema violations that survive careful prompting are exactly what the feature addresses, because it makes the response follow a specific schema. That matters in a script like yours, where one absent field can break the next step.

Your task is a standard fit. Generating structured reports is one of the typical uses, along with extracting data from text or images, sorting content into categories and formatting API responses.

With the Anthropic Python SDK, the recommended route is `client.messages.parse()` and a Pydantic class:

```python
from pydantic import BaseModel
# ...

class StatusReport(BaseModel):
    project: str
    summary: str
    blocked: bool

client = Anthropic()

response = client.messages.parse(
    model="claude-opus-5-6",
    max_tokens=1024,
    messages=[{
        "role": "user",
        "content": "Write a status report from these notes: Atlas redesign is waiting on copy, so launch cannot proceed.",
    }],
    output_format=StatusReport,
)
print(response.parsed_output)
```

Passing the class as `output_format` hands the plumbing to the SDK. It transforms the Pydantic model's schema, sends it in the `output_config.format` request field, validates what comes back, and gives you the parsed `StatusReport` in `response.parsed_output`.

Keep one error path in the script, since a response might still miss the schema in rare cases.